A slug, in the corporate-legal `matter-workspace` skill of Anthropic's claude-for-legal repository, is the name of a matter's folder, written in lowercase with hyphens. The skill's examples are `acme-msa-2026`, `zenith-renewal` and `vendor-xyz-nda`. When a matter is being created, Claude is told to confirm that the slug is not already present in `matters/<slug>/` or `matters/_archived/<slug>/`, and to ask the user for a different slug if it is.